Kwame's dissertation chapter is due soon, and the part that surveys the field is still blank. He does have an argument map that Claude drew from his attached linguistics papers, with clusters grouping papers by claim and tension lines marking where camps disagree. He has already checked it against his own reading.

Claude can draft that part of the literature review using the map as the outline, writing one paragraph per cluster and one per tension line. In the same conversation he asks:

```
Draft the "state of the debate" section for my lit review from
this map. One paragraph per cluster, then one per tension line.
```

The paragraphs come from what the map shows, so they follow an outline he has tested. Kwame takes Claude's draft and edits from there.